The certificate step stopped with an error while a developer at a furniture maker was connecting an assembly-instructions server to Claude Enterprise. His habit from other tools is to wipe the output folder and start clean.

For an MCP tunnel on Docker Compose with the setup token option, that folder should stay. The setup component writes its certificate authority (CA) and the proxy's server certificate to `data/`, and it keeps a CA that it finds there. If setup fails, keep `data/`, correct the setup error, and run the same command again with the Owner's setup token:

```bash
(
  printf 'Setup token: '; read -rs API_TOKEN; echo
  export API_TOKEN
  docker compose run --rm -T -e API_TOKEN setup </dev/null
)
```

A successful run is easy to recognize, because the log ends with `init completed successfully`. This option uses the tunnel certificate API, which is in beta.